A keyword list decides whether hotel checkout comments are happy or unhappy, and it files "not bad at all" under complaints. The front desk wants a better verdict, fast enough to catch a guest before they leave the lobby.

A two-way label is a simple, speed-critical task, which is the only kind of work `claude-haiku-5-5` should be picked for on the Claude API. It costs $0.10 per 1M input tokens and $0.50 per 1M output tokens. In the Python SDK:

```python
simple_response = client.messages.create(
    model="claude-haiku-5-5",
    max_tokens=1024,
    output_config={"effort": "low"},
    messages=[{"role": "user", "content": "Classify this as positive or negative"}]
)
```

The effort setting sits inside the `output_config` dictionary, here with the value `"low"`, and `max_tokens` caps the reply at 1024 tokens. The hotel adds the guest's comment to the message content.